# Decision guide: whole document or RAG?

An application that asks Claude questions about documents has two ways to supply the text. It can extract everything and put it straight into the prompt with the user's question, or it can use Retrieval Augmented Generation (RAG), which splits documents into smaller chunks and sends only the chunks relevant to each question.

**Could the document exceed what Claude can process?**
Claude has a hard limit on the amount of text it can take in. A document that is too long rules out the include-everything approach. Chunking scales up to very large documents.

**Are there several documents?**
The chunking approach works across multiple documents. RAG is at its strongest with large document collections where precise, contextual answers are needed.

**Do cost and speed matter?**
Prompts built from a few chunks are smaller, so they cost less and run faster. They also let Claude concentrate on the most relevant content.

**Can the team take on the extra engineering?**
RAG needs more upfront work than pasting in a full document. Plan for these tasks:

| Requirement | What the developer has to do |
|---|---|
| Preprocessing | Split the documents before questions are asked |
| Search | Build a mechanism that finds the relevant chunks |
| Chunking method | Choose among the many ways to chunk text |

**Making the call**
RAG is not automatically the right choice. Weigh the gains in focus, scale, cost and speed against the added complexity for the specific use case, and adopt RAG when the benefits come out ahead.